A review of an application's Claude API traffic may ask which paths come without HIPAA eligibility and without zero data retention (ZDR) because they belong to the Claude Managed Agents beta. The HIPAA status there is "Not eligible", and the ZDR status is the same except for self-hosted Managed Agents under Legacy ZDR. Three paths are listed as applicable to these terms: `/v1/environments`, `/v1/sessions` and `/v1/agents`.